**Test plan: four fixtures for a Claude Managed Agents preview consumer**

A preview consumer is client code that reads the `event_start` and `event_delta` events sent by a Claude Managed Agents (beta) stream when live previews are on, and shows assistant text while the model is still generating it. The fixtures below are recorded event sequences to replay against that code.

**Fixture 1: a normal turn.** Replay the fixed order of a successful turn:

1. `session.status_running`
2. `span.model_request_start`
3. `event_start`
4. the `event_delta` events
5. the buffered `agent.message`
6. `span.model_request_end`

Assert that the running text grows during step 4 and that the content of the message replaces it at step 5.

**Fixture 2: identifier matching.** Use one value, such as `sevt_01abc...`, for `event_start.event.id`, for `event_id` on every delta and for the `id` of the buffered message, because the platform always makes these three equal. Assert that `event_start` produces an empty entry for that value, and that each delta appends `delta.content.text` under the key `(event_id, delta.index)`.

**Fixture 3: an interrupted or failed turn.** Remove step 5 and keep step 6. A turn that errors or is interrupted may never deliver its buffered message, while `span.model_request_end` still arrives. Assert that no preview remains open after that event.

**Fixture 4: thinking.** Replay an `event_start` whose nested `type` is `agent.thinking`, with no deltas after it, followed by the buffered `agent.thinking`. Only `agent.message` previews have deltas. Assert that the consumer treats the start event as a signal that thinking has begun, and that it tries to read no text from either event, since neither one carries thinking content.